**`document_index` in Claude API citations**

`document_index` identifies which document a citation's quote comes from when a Claude API request includes several. The number follows the order in which the documents were sent: the first is 0 and the second is 1. If an app sends a returns policy and then a warranty, the quote "Opened blenders can be returned within 15 days." has `document_index` 0, and "The motor is covered for two years." has `document_index` 1.